**Q: I assumed Claude Tag always opens a PR when you show it a failure. Can I just get an explanation and let my team decide what to do?**

A pull request isn't the only possible result. You can ask Claude Tag for the root cause alone by posting a prompt like this in Slack:

```text
@Claude why is this failing? Trace it to a cause and post what you find — diagnosis only, no fix.
```

The wording matters because it names a cause as the deliverable instead of a patch. That keeps the session from running ahead into code changes nobody requested. Claude posts its findings in the thread, and the choice of how to respond remains with your team.